`messages.append` is called twice between turns when the Python SDK continues a conversation with the Claude API's advisor tool (beta). The first call stores the previous `response.content` in full, including any `advisor_tool_result` blocks. The second adds the new user message. Here `claude-sonnet-5` is the executor that does the work, and `claude-opus-5-6` is the advisor that it can consult.

```python
tools = [{"type": "advisor_20260301", "name": "advisor", "model": "claude-opus-5-6"}]

messages.append({"role": "assistant", "content": response.content})
messages.append({"role": "user", "content": "Now add a max-in-flight limit of 10."})

response = client.beta.messages.create(
    model="claude-sonnet-5",
    max_tokens=16000,
    betas=["advisor-tool-2026-03-01"],
    tools=tools,
    messages=messages,
)
```